In the Design canvas that Anthropic's `k12-lesson-differentiation` skill has Claude build, every printed page is its own fixed US-Letter artboard of 816 × 1056, one artboard per sheet of paper. Artboards are laid out left to right in reading order. Each is named for its document and page number, like `worksheet_group_a-p1` and `worksheet_group_a-p2`, and uses the document's plain name as its title. The worksheets are always fixed pages, never tall or flowing ones.